**Reply to a cleanup request: leave the `anthropic-cmek` key alone**

Hi Dana,

You asked whether we can delete the AWS KMS key labeled `anthropic-cmek` and point our workspace at a newer one. We can't do either safely, and here is why.

That key serves customer-managed encryption keys (CMEK) on Claude Platform on AWS, which means it protects the data of the workspace that it is attached to. Deleting it would put that data beyond Anthropic's ability to recover.

Pointing the workspace at a different key isn't available. An attached key stays with its workspace for good, with no option to remove it or substitute another. We accepted that when we attached it in the Claude Console. On the Data retention page we selected the workspace in the top dropdown, chose the key under **Encryption key**, and clicked **Save**. We then checked the box stating that we had read the CMEK documentation, clicked **Confirm**, and saw **Workspace settings updated.**

You also listed Access Transparency as a setting to turn off. Attaching a key enables it for the workspace unless it is already enabled, and it can't be turned off afterward, so please strike that item too.

Your last question was about automation. For future workspaces, we don't need the Console to add or attach a key, because the endpoints listed in the IAM actions documentation let us script those steps. Attaching a key remains irreversible, so I'd like someone to check the workspace and the key ARN before any such script runs.

Thanks,
Ravi